Before adding one more large document to a Claude API conversation, an application can check whether the request is likely to fit in the model's context window. An advance estimate comes from the token counting API. Once the request has run, the real consumption needs no separate call, since each response reports it in its `usage` field.